A backend developer, Arjun, lets Claude work through long refactoring jobs in Auto mode, where a safety check reviews Claude's actions and blocks risky ones. He has heard that something changes in February and asks whether his jobs will start stalling. In Claude Desktop on 3P with Google Cloud's Agent Platform, the answer depends on whether the provider reviews the session's actions.

Claude Code's built-in safety check, which covers actions that the provider doesn't review, ends on February 16, 2027, at 10 AM Pacific Time (18:00 UTC). After that, sessions that get the provider's review work as before. An action that needs a review and doesn't get one waits for a user's approval or doesn't run. Arjun asks his administrator to confirm the provider's review for the model he uses and to update his app to 19.9903.1 or later beforehand.